**Q: Salesforce SOSL statement shape? And how do I say which fields come back?**

SOSL, the search syntax sent to Salesforce's `GET /search` endpoint, has this form in the salesforce-api skill of Anthropic's claude-tag-plugins repository, with brackets marking optional clauses:

```
FIND {term} [IN searchGroup] [RETURNING objSpec[, ...]] [WITH ...] [LIMIT n]
```

The `searchGroup` picks which fields are searched: `ALL FIELDS`, `NAME FIELDS`, `EMAIL FIELDS`, `PHONE FIELDS` or `SIDEBAR FIELDS`. The fields that come back are set in `RETURNING`, where each `objSpec` names an object and puts its fields, filter, ordering and limit in parentheses. Several `objSpec` entries can be listed, separated by commas. A statement with one `objSpec` looks like this:

```
FIND {acme west} IN NAME FIELDS RETURNING Account(Id, Name WHERE Industry='Tech' ORDER BY Name LIMIT 10)
```